`error.details.error_code` is the response body field in which the Claude API's Update API Key endpoint (`POST /v1/organizations/api_keys/{api_key_id}`) reports the error codes listed for it, such as `org_api_key_limit_exceeded`. Those endpoint-specific codes are not the only possible failures: like any other method, Update API Key can also return the Claude API's general HTTP errors.